`contact_center_routing_profile:read:admin` is described as "View routing profile information." in the list of Zoom's classic OAuth scopes. It spans both kinds of routing profile in Zoom Contact Center. For agents, the associated APIs are Get an agent routing profile and List agent routing profiles. For consumers, they are Get a consumer routing profile and List consumer routing profiles. The entry is part of `classic-scopes.md`, the OAuth reference in the Zoom plugin of the anthropics/knowledge-work-plugins repository.